**Finding out who pays and whether spending is capped**

A finance officer stops by Nadia's desk with two questions about the research division's Claude use: which account is funding it, and whether a ceiling has been set on what it can spend. Nadia owns the division's organization but has never looked this up.

The **Billing** page of the Claude for Government organization admin portal has both answers. It shows the billing account that funds the organization, along with any spend caps.

One condition can surprise an owner who goes looking for it. The Billing tab appears in the portal's navigation only when it applies to the organization, so an owner of a different organization may not see it at all. If Nadia's navigation includes the tab, she can read the funding account and caps from there for the finance officer.